After a teammate edited settings on a storage bucket connected to Claude Platform, Dmitri spent an afternoon wondering whether Anthropic still considered the bucket healthy. He wants to be told when it goes bad and when it is fine again.

Two events in the Claude API's beta webhooks answer that for External Storage. `external_storage.failed` means the bucket of an External Storage failed Anthropic's check, and `external_storage.recovered` means the bucket passes the check again. The `data` of both has `external_storage_id`, an ID of the form `estrg_...`, plus `organization_id` and `id`.

```json
{
  "type": "external_storage.failed",
  "external_storage_id": "estrg_...",
  "organization_id": "<organization ID>",
  "id": "estrg_..."
}
```

Dmitri opens an incident on the failed event and closes it when the recovered event names the same `external_storage_id`. He leaves the deprecated `id` field alone and does not expect a `workspace_id`, since these events have none.